# Comparison: how prompts, Skills, Projects and subagents handle context in Claude

Four of the building blocks in Anthropic's March 5, 2026 guide "Skills explained" differ in how information reaches Claude and where it is kept.

**Prompts supply context in the moment.** They are instructions written in natural language during a conversation, and the guide calls them "ephemeral, conversational, and reactive." Although they are the primary way of interacting with Claude, they do not carry over between conversations. For repeated workflows or specialized knowledge, Anthropic suggests capturing them as Skills or project instructions.

**Skills load context in stages.** These folders of instructions, scripts and resources use progressive disclosure. Claude scans the available Skills when a task arrives and sees metadata first (~100 tokens), enough to know when a Skill applies. Full instructions (<5k tokens) follow when needed, and bundled files or scripts load only as required.

**Projects share context across chats.** On all paid Claude plans, a Project is a self-contained workspace with its own chat histories, its own knowledge base and a 200K context window for documents, context and custom instructions. Each chat in the project can draw on whatever was uploaded. Near the context limits, Claude turns on Retrieval Augmented Generation (RAG) mode to raise capacity by up to 10x. The guide adds that projects in Claude Code now work differently.

**Subagents keep a separate context.** Offered in Claude Code and the Claude Agent SDK, these specialized AI assistants each have their own context window, along with a custom system prompt and specific tool permissions. A subagent completes a discrete task independently, and its results go back to the main agent.